**I assumed Mutiny, the sales-asset company, only started using language models once Claude Opus came along. Is that right?**

No. Mutiny started integrating large language models in 2022, before the arrival of Claude Opus 4 led it to re-architect its system. The early work was limited, though. According to Anthropic's case study of the company, the AI of that period could pull styling from a website, write text variations for different target companies, and carry out basic research. Each of those tasks needed its own well-defined guardrails, and Mutiny had no way to combine them in new ways, so the capabilities stayed isolated from one another.